Every time a new version comes out, Kwame walks a USB drive around forty Ubuntu desks at a factory to update Claude Desktop. He wants the machines to pull the file from an internal server instead.

The offline package of Claude Desktop on third-party (3P) for Linux can be served from an organization's own apt repository. Kwame's steps are these:

1. Download the new `.deb` and check its signature.
2. Rename the file with `dpkg-name`, a tool from the `dpkg-dev` package, and add the file to the repository.
3. Sign the repository with his own key, and name that key with `signed-by` in each device's apt source.

A colleague suggests skipping the key setup by writing `trusted=yes` in the apt source. Kwame shouldn't use that option, because `apt` then accepts the repository without a valid signature.